**Do I still need to unset a blank `ANTHROPIC_API_KEY` for the Ruby SDK?**

*Our container template always defines it, sometimes as an empty string. We've been deleting it at startup so the auth token gets noticed.*

You can drop that workaround on the Ruby SDK release for Claude API version `2026-10-21`. When `Anthropic::Client.new` gets no credential argument and searches the environment, it treats an empty `ANTHROPIC_API_KEY` as unset, and does the same for an empty `ANTHROPIC_AUTH_TOKEN`. With a blank key and a real token, the token is chosen.

The workaround made sense before: earlier Ruby releases let an empty `ANTHROPIC_API_KEY` mask the token and all later sources, namely `ANTHROPIC_PROFILE`, the workload identity federation variables, and the active profile on disk.